After archiving the `gha-deploy` federation rule, an administrator lists the organization's rules through the Claude Admin API and no longer sees it. The rule was only soft-deleted, and Workload Identity Federation (WIF) lists hide archived entries unless asked otherwise. Service-account and federation-issuer lists follow the same default. To see archived entries in any of the three, the request needs `include_archived=true`.